No lock protects the inputs of an unfinished dream in Claude Managed Agents. A dream (research preview, Claude API) reads one memory store and a set of past sessions to produce a reorganized store. Suppose a teammate deletes one of those sessions while the job is `running`: the deletion is not blocked, and the dream fails with `input_session_unavailable`. Archiving or deleting the input store during `pending` or `running` is also allowed and causes a failure with `input_memory_store_unavailable`. The 400 response during those two states is reserved for archiving the dream resource.